# Troubleshooting: the Claude Code approval dialog keeps returning

**Symptom:** You approved your organization's server-managed settings (central configuration for Claude for Teams and Enterprise), yet Claude Code shows the security approval dialog again.

**Background:** Claude Code stores the approval in your configuration directory, `~/.claude` by default or the location named by `CLAUDE_CONFIG_DIR`. The scope of the record follows the credential used for the settings fetch. With any credential, a change to the settings that require approval brings the dialog back. Check your credential below for further causes.

**claude.ai login from `/login` or `claude auth login`, or the keyless Console sign-in.** One approval exists per organization, and the account that approved most recently holds it. If your session is one where Claude Code asks for approval, another account signing in to the same organization triggers the dialog.

**Claude apps gateway sign-in.** Approval is stored per gateway. Signing in to a different gateway prompts again, and so does accepting a new certificate for the same one. A loopback development gateway reached over plain HTTP gets no saved approval, so expect the dialog after every sign-in.

**API key, `CLAUDE_CODE_OAUTH_TOKEN`, or any other credential.** A single approval is kept with the cached copy of the settings. Running `/logout` or `claude auth logout` deletes that copy, and the dialog returns afterward.

**None of those match?** Ask your administrator whether `sandbox.network.allowedDomains` changed. That key needs no approval by itself, but approving `sandbox.credentials` or `sandbox.network.tlsTerminate` also approves the allowlist entries in the same delivered settings, since both settings act on that list. Adding or removing an entry prompts again.